Logs or screenshots, a stack trace or error message, reproduction steps, an account of what changed recently, and a comparison of expected and actual behavior are all useful starting material for a debugging session. Any of them helps, according to the request for a problem description that opens a session of `/debug`, the debugging skill in Anthropic's Engineering plugin from the knowledge-work-plugins repository.